**Working without Claude Design Admin in standalone Claude Design**

Claude Design Admin, an Enterprise custom-role permission for the standalone Claude Design app, gates only publishing a design system, setting the organization default, and deleting a design system. Users who lack it keep the ability to create, edit, and use any published design system. An attempt at one of the three gated actions shows them a note telling them to contact their administrator.